Someone who wants to test a skill by running evals, meaning evaluations, or to benchmark a skill's performance with variance analysis, has a Claude marketplace plugin intended for that work. The same plugin is meant for users who are starting a skill from scratch and for users who already have a skill and want it updated or optimized. These four uses are the ones given in the marketplace listing for Skill Creator.